HIPAA eligibility does not extend to memory stores, the beta feature of Claude Managed Agents that lets an agent keep information across sessions. The status is "Not eligible". This is not specific to memory: the ineligibility applies to all Managed Agents sub-features. An agent that runs without a memory store is still using Managed Agents, so leaving memory out does not change the HIPAA status.